**Which account to use when signing Claude Tag in to an MCP server**

Because Claude acts as whichever account an admin logs in with, the login for a custom MCP server should be an account created for Claude, for example a service account. It has to be able to reach the MCP server; access to Claude itself isn't required of it. Start and complete the login in one browser. In Claude Tag, this flow begins with the sign-in button on the **Sign in** tab, shown after the server is chosen.